**Q: So my user walked away while an MCP task was waiting for their answer to a prompt, and now I'd like to abandon the whole thing. Do I have to answer the prompt before I can cancel?**

No answer is needed first. Under SEP-1686 (Tasks), the Model Context Protocol proposal created 2025-10-20, requestors (the parties that sent the task-augmented request) MAY send `notifications/cancelled` at any time during task execution. That includes while the task is in `input_required`, the status for a task waiting on additional input. If a task is cancelled in that status, the receiver executing it SHOULD also disregard any pending responses to associated requests, such as a late reply to the elicitation. SEP-1686 is preserved as a historical record of the experimental tasks feature in the `2025-11-25` specification.